Enabling the Compliance API on Claude Platform on AWS happens in the Claude Console: open the Compliance page (platform.claude.com/data-controls/compliance) and switch on the toggle labeled **Compliance API**. An IAM principal with the `AnthropicFullAccess` policy already has the action this requires. Any other principal must be granted that action on `Resource: "*"`, and its name is `aws-external-anthropic:UpdateComplianceSettings`.